**A returning user signed in with Claude again and I received another `refresh_token`. Should I keep the old one too? And what do I key it on?**

Replace the old one. When your Sign in with Claude app (beta) has **Offline access** on and requests the `offline_access` scope, the response to Step 3, where you exchange the code and code verifier at `auth.claude.com`, adds a `refresh_token`. Hold on to it through ID token validation. In Step 5, where you create or link the account, store it with the user's `sub`, overwriting any refresh token you saved earlier. That stored token is what lets your app get a new ID token without sending the user back to Claude.